First enablement of Anthropic's Compliance API sets how far back an organization's Activity Feed, the event log of who did what and when, can reach. Recording is not retroactive, and earlier activity is not backfilled. Access Transparency events are an exception: for an organization enrolled in Access Transparency, they are recorded even while the Compliance API is off, so some can predate first enablement.